**The chain from a refused body to an uninspected prompt**

Consider a 5 MB conversation headed for a Claude Enterprise organization's AI security server. A proxy limited to 1 MB, or a JSON parser limited to 100 kB, refuses it. Inference hooks count that refusal as a webhook failure, and if failure handling is **Allow the request**, the model gets the prompt with no inspection. Transcripts are never shortened, bodies typically stay under about 10 MB, and 64 MiB is the protocol maximum. The defaults to raise are nginx `client_max_body_size` and Express `express.json()`.